Debugging custom UI or event flow problems in the Zoom Windows Meeting SDK should begin, in the recommendation of the Zoom plugin's `zoom-meeting-sdk-windows` skill, with one particular document read before the others. The skill, part of Anthropic's knowledge-work-plugins repository, describes it as the fastest route to understanding how the SDK's parts fit together. That document is the SDK Architecture Pattern, at the path `concepts/sdk-architecture-pattern.md`.